A quality lead at a software company compares public test results for two top Claude models and finds that both answer nearly everything correctly. Anthropic's July 24, 2026 model selection article explained the problem. Benchmarks are sets of pre-determined tasks or scenarios with known solutions, often for a specific domain, and they can be helpful directional guides across model classes and providers. Powerful models such as Opus and Fable, however, can solve almost all the questions on a test, which is called saturation. In those cases Anthropic recommended using the models on real workloads or testing them with custom evaluations. These are typically a curated set of problems drawn from production, including difficult tasks where current tools fall short, with success criteria the team defines.